**Separate development and production apps in Zoom Marketplace**

"Always create separate apps for development and production" is the rule given in the testing guide of the Zoom plugin for Claude, found in Anthropic's knowledge-work-plugins repository. Both apps are created in Zoom Marketplace (`https://marketplace.zoom.us/`). The development app, named for example "MyApp - Development", serves testing and debugging and has a Dev Client ID and Secret. The production app, such as "MyApp - Production", serves live users and has its own Prod Client ID and Secret.